The `headers` setting of an HTTP hook in Claude Code lost control over two header names in version 2.1.326, dated November 16, 2026. HTTP hooks began to ignore `Content-Length` and `Transfer-Encoding` when either appeared in `headers`. With that change, the length of the hook's request came from the request body and not from a value written into the setting.